A museum's visitor services analyst has two spreadsheets, one with 600 survey responses and one with 7,000 ticket sales, and asks whether either is too big for a single shareable file. The build-dashboard skill (`/build-dashboard`) in Anthropic's Data Analyst plugin (anthropics/knowledge-work-plugins) produces a self-contained HTML dashboard with the data embedded, and its data size guidelines cover both cases.

Datasets under 1,000 rows can be embedded directly in the HTML with full interactivity, so the 600 responses go in as they are. Datasets of 1,000 to 10,000 rows can also be embedded in the HTML, but they may need pre-aggregation for charts. Pre-aggregation means summarizing rows before embedding, such as storing monthly totals. The 7,000 ticket sales therefore fit in the file, though their charts may need summarized figures.